About 110 employees work at Shahs of Kabob in South Florida, whose owner, Amin, received early access to Anthropic's proactive agent. He went through invoices one store at a time and also applied the agent to marketing, customer support, and accounting. His comment on the experience was that "It brings it all together," followed by "I don't need to open up 100 tabs." The app he was describing is Claude Duet.